# How to get an MCP tunnel upgrade through Helm when the digest is refused

This procedure is for an operator who runs a Claude Enterprise MCP tunnel on Kubernetes with the Helm chart, and whose tunnel client has logged `is below minimum supported version`.

**1. Pick the upgrade path.** Most tunnels upgrade to the latest release. A research preview tunnel that runs a release before 3.0.0 takes the upgrade from research preview instead.

**2. If Helm stops with `chart reference digest mismatch`, check your own values.** The chart address in your command carries a chart version and a digest. Compare both with your records or with the MCP tunnel releases list, and fix whichever is wrong. The error also shows the registry's digest. Leave it out of your command, because it can belong to a replaced chart.

**3. Escalate when both values are correct.** Contact your Anthropic account team.

**4. Unblock an urgent change in the meantime.** Remove `:<chart-version>` from the chart address, and keep the digest that you verified. Only the version part goes. The digest stays as it is.

**5. Look in the right place if the new pod has trouble.** Proxy errors appear in the proxy's log, but on Helm a new pod logs startup errors in its `check` container. After you edit a setting, apply the change.

If the tunnel client doesn't connect, run its `doctor` command against a pod that isn't Ready and fix the check that fails:

```bash
kubectl -n mcp-tunnel exec <pod> -c tunnel-client -- \
  /tunnel-client doctor --config /etc/tunnel-client/config/tunnel-client-config.yaml
```

An install with another install name uses that name in place of `mcp-tunnel`.